Jittered exponential backoff governs the spacing of retries for Claude Managed Agents webhooks. After a delivery to your HTTPS endpoint fails, the wait before the next attempt falls between 5 and 120 seconds, and there are up to three attempts per endpoint per event. One exception applies: a response that triggers auto-disable, the automatic switching off of the endpoint, is never retried. A `3xx` redirect is such a response, and it disables the endpoint on the first attempt.